The founder of a two-person startup has a prototype agent that clicks through websites, but it fails too often and costs more to run than he would like. He wants examples of how others address both problems. The README of Anthropic's browser-use-demo sends readers with this need to the Computer Use Best Practices quickstart, which shows common patterns for making computer-use and browser-use agents more reliable and cost-effective. Seven patterns are listed: explicit tool definitions, image sizing and pruning, prompt caching, server-side compaction, batched tool calls, a sandboxed shell, and trajectory recording. The browser demo itself is deliberately minimal, which is why its README refers readers to that other project for these patterns. The founder can run the Computer Use Best Practices quickstart natively on macOS and compare his prototype against each item in the list.